**Q: I'm working on my fork in a Claude Code cloud session and realized I need the upstream repo too, which belongs to another GitHub owner. I think I can attach it without starting over?**

You can. The Claude Code 2.1.282 changelog added, for cloud sessions, attaching a repository from a different GitHub owner to a running session that already has one. A fork's upstream is its own example, and sessions started from Slack are included.

The same changelog also added two links, "Open repository" and "Open compare page", to the repository menu of a cloud session whose repository is hosted on a Git server other than GitHub.